A platform engineer put a plan-review check in a skill's hook. When colleagues type `/plan` and a sidebar opens, Claude goes ahead with the work and the check never runs.

The check depends on `ExitPlanMode`, the Claude Code tool that presents a plan for approval before Claude leaves plan mode. When `/plan` opens a sidebar, Claude carries out the plan without calling that tool. There is one exception. If a hook in a settings file or in a plugin's `hooks/hooks.json` names `ExitPlanMode` in its matcher, the setting that picks which tools trigger a hook, when the session starts, `/plan` enters plan mode instead.

A skill's hook does not qualify for that exception, and neither does a `*` matcher or a permission rule on `ExitPlanMode`. The engineer can turn off the sidebar, or move the hook into a settings file or plugin hooks file with the tool named in the matcher, then start a new session.